Treblle is a plugin listed in the Claude plugin marketplace. It gives read-only access to a user's data in Treblle, and its listing names seven kinds of data: APIs, requests, endpoints, customers, incidents, specifications, and governance reports. Because the access is read-only, the plugin is for looking at that information and does not change it.